The Anthropic Python SDK sends MCP connector requests (beta) through `client.beta.messages.create`. Alongside `model`, `max_tokens` and `messages`, the call takes `mcp_servers`, `tools` and `betas`. Because the toolset below has nothing but `type` and `mcp_server_name`, all tools of the Model Context Protocol server are enabled with default configuration.

```python
client = anthropic.Anthropic()

response = client.beta.messages.create(
    model="claude-opus-5-6",
    max_tokens=1000,
    messages=[{"role": "user", "content": "What tools do you have available?"}],
    mcp_servers=[
        {
            "type": "url",
            "url": "https://example-server.modelcontextprotocol.io/sse",
            "name": "example-mcp",
            "authorization_token": "YOUR_TOKEN",
        }
    ],
    tools=[{"type": "mcp_toolset", "mcp_server_name": "example-mcp"}],
    betas=["mcp-client-2025-11-20"],
)

print(response)
```